**Two levels of outcome in a Message Batch (Claude Ruby SDK)**

A Message Batch in the Claude API reports its state at two levels. The batch as a whole has a `processing_status`, and each request inside it produces a result with its own `type`. A status of `:ended` describes the batch, so a program still has to read the individual results to learn what happened to each request.

In the Ruby SDK both values are Symbols. Writing `processing_status == "ended"` or `when "succeeded"` compares a Symbol with a String, and such a test is never true.

A result takes one of four types. With `:succeeded`, the reply is available as `result.message`. The name promises less than it seems to, since a refusal and a reply that was cut off are filed under it too, and `result.message.stop_reason` has to be checked. With `:errored`, the request failed, and the error kind is read from `result.error.error.type`. The remaining two, `:canceled` and `:expired`, can be handled together in an `else` branch that records `result.type`.

```ruby
outcomes = {}

client.messages.batches.results_streaming(batch.id).each do |entry|
  result = entry.result
  outcomes[entry.custom_id] =
    case result.type
    when :succeeded
      message = result.message
      text = message.content.filter_map { |block| block.text if block.type == :text }.join
      { stop_reason: message.stop_reason, text: text }
    when :errored
      { error: result.error.error.type }
    else
      { type: result.type }
    end
end
```

The text is assembled with `filter_map`, which keeps the `text` of blocks whose type is `:text`, and `join` merges the pieces into one String.

The hash is indexed by `entry.custom_id` for a reason. The stream may deliver entries in a different order from the one used at submission, so the identifier assigned to each request is the way to match an outcome to the request that produced it.